**How many groups, and along which lines**

Four to six is the recommended starting count, and management gets hard beyond 8–10, so a new split is justified only by a clear divergence in usage patterns. The dividing line should be job function and use case: separating engineers from salespeople tells an admin more about consumption than separating North America from EMEA. Team-based divisions also let smart reports return findings concrete enough for action. These guidelines apply to the groups used for role-based access controls in Claude Enterprise.